**Where do I start on an MCP eval, and can I split that first bit across subagents?**

Start with the API documentation, and yes, split it. Step 1 of the evaluation process in Anthropic's mcp-builder skill is called Documentation Inspection. You read the documentation of the target API to learn its available endpoints and functionality, and where something is ambiguous, you fetch additional information from the web. The guide says to parallelize this step "AS MUCH AS POSSIBLE." It also sets a boundary on the parallel work: each subagent should only be examining documentation, whether from the file system or on the web.